A Model Context Protocol (MCP) server sometimes needs more information from the user, or a confirmation of an action. A client that is able to collect such input on the server's behalf says so in the capabilities that it attaches to each request. Under protocol version `2026-07-28`, those capabilities live in the `_meta` field `io.modelcontextprotocol/clientCapabilities`, and the entry that signals this ability is `"elicitation": {}`.